The report-builder skill in Anthropic's Small Business plugin tells Claude, "Do not invent a number." If a data source returned nothing, Claude writes "n/a" in place of the figure and names which data source came back empty. The skill gives its reason directly: a plausible-looking guess in a report the owner forwards to their bank is a serious failure.